**Can I find the failing prompt in Recent errors?**

*There's an entry reading `HTTP 413` · `1.3 MB`. I'd love to open the payload and see what it was.*

You can't from there. On the Claude Enterprise Inference hooks settings page, **Recent errors** entries never include request content or your endpoint URL. What you're seeing is a `DlpWebhookStatusError` entry, which can show the HTTP status that your AI security server returned and the size of the request body that Anthropic sent.

Every entry gives the time, an error type and a category. The category `webhook_error` means a problem with your endpoint or the connection to it, and `relay_error` means a failure inside Anthropic's systems. The list holds the 10 most recent failures and clears an hour after the last one.